**Who does what once the tunnel is running**

Deploying a Claude Enterprise MCP tunnel is the engineer's job, but registering its servers in claude.ai falls to an Owner or Primary Owner. That person needs three things from you: the connector URL, the authentication settings to select, and any OAuth client ID. They click **Add** or **Add connector**, go for the custom option (type **Web** when the dialog asks), fill in URL, name and authentication, and finish with **Add**. In this standard flow **Tunnel OAuth configuration** stays off. All of it happens under **Organization settings > Connectors**.